**Q: What should my planning sheet for Claude Enterprise access capture? I want something concrete to fill in.**

Go through your groups one by one and note three things for each: the surfaces it gets on day one, the surfaces you will phase in later, and the reason behind each choice. A surface is a place members use Claude, such as Claude chat, Claude Cowork, Claude Code or Claude for Microsoft 365. Then keep a separate list of every group receiving Claude Code. That grant comes with a boundary-configuration task for your platform lead, who sets which files, commands and network destinations Claude Code can reach for each group.